# Troubleshooting: Claude Gives a Notice or No Reply in a Slack Channel

**Symptom.** Someone mentions Claude in a Slack channel and receives a notice, or receives no reply at all.

**One cause to check.** The channel may still be set to **Legacy (disabled)**. Legacy is the earlier Claude in Slack, and that generation is retired. Its replacement, Claude Tag, is the second generation of the Claude app in Slack. A mention in a channel left on Legacy gets a notice or no reply.

**Fix.** An admin moves the channel off Legacy:

1. In Claude Tag admin settings, go to **Claude's access > Channels** (`https://claude.ai/admin-settings/claude-tag?access=channels`).
2. Open the channel's page.
3. On its **Advanced** tab, set **Claude Tag version** to **New**.

**What differs after the switch.** People who knew the earlier app will notice four changes.

- *Identity.* Under Legacy, each user linked their own claude.ai account. Claude Tag uses one agent identity with org-level service credentials.
- *Sessions.* Legacy spawned a session per request. Claude Tag keeps one persistent session per thread, and that session is shared.
- *Memory.* The earlier app had none. Claude Tag has per-channel memory, plus workspace notes shared from public channels.
- *Proactive work.* Legacy did none. Claude Tag does proactive work through routines, which are scheduled or run-once tasks it runs on its own, and through channel watching.